Background nested subagents in Claude Code, meaning background subagents launched by another subagent, report differently depending on how Claude Code runs. In an interactive terminal session, the spawning subagent waits for their results before it finishes, so only the top-level subagent's summary comes back to you. With `claude -p` and the Agent SDK, the spawning subagent waits only for a foreground nested subagent. A background one that outlasts the subagent that spawned it delivers its report to your main conversation.